A marine ecologist gets a new laptop and goes looking for an installer for the research app where she kept a season's worth of plankton analyses. She finds no download and worries that the projects on her old machine are about to disappear.

The app she remembers is the standalone Claude Science desktop app, and it has closed. Claude Science is now part of Claude. Access to the desktop app ended on December 16, 2026, or on January 8, 2027 for Enterprise, and the app is no longer offered for download, which is why she can't install it on the new laptop.

Her analyses are not deleted when access ends. To keep working with them, she adds her saved work to Claude at claude.ai/move-claude-science. The Claude Science migration FAQ covers questions about the move.